No separate requests are needed to end Claude's pause and to deliver a finished job's outcome. Take a coding agent on the Messages API that uses async tools with `claude-opus-5-6`: `run_tests` (`toolu_01`) was left running, and the model then called `wait` (`toolu_02`). Once the tests finish, the application sends two `tool_result` blocks, the wait answer and after it the late final result of `run_tests`, inside one `user` message.

```json
"content": [
  { "type": "tool_result", "tool_use_id": "toolu_02", "content": "A result arrived." },
  { "type": "tool_result", "tool_use_id": "toolu_01", "content": "227 passed, 1 failed: test_login" }
]
```